A rotation student runs the standard quality metrics on his chromatin accessibility matrix and finds a column that counts genes per cell. His data has no genes in it, only peaks, and he wonders whether something loaded wrongly.

The column names are misleading here, and the scvi-tools skill in Anthropic's Bio-Research plugin addresses this in its reference for PeakVI, a deep generative model for single-cell ATAC-seq (scATAC-seq) data. When scanpy's `sc.pp.calculate_qc_metrics` runs on scATAC-seq data, `n_genes_by_counts` holds peaks per cell and `total_counts` holds fragments per cell. The reference therefore copies the two values into columns named for what they measure:

```python
sc.pp.calculate_qc_metrics(adata, inplace=True)

adata.obs['n_peaks'] = adata.obs['n_genes_by_counts']
adata.obs['total_fragments'] = adata.obs['total_counts']
```

Here `sc` is scanpy and `adata` is the peak-cell matrix. The later cell filters in the reference use `n_peaks`.